The Download menu on the Claude for Government Analytics page, outside the Breakdown tab, saves the page's usage and credit figures as CSV files. Its All entry downloads a ZIP archive of the current view with one CSV file per table, and each other entry downloads a single table. The archive includes `export_info.csv`, which records when the export was made, the organization, the view, the window and its date range, and the time zone that the dates are in.